**Q: From the name, I assume the `bull-bear` skill in the Daloopa plugin for Claude only gives two scenarios, an upside and a downside. Is that right?**

No, there are three cases. The Daloopa plugin's listing in the Claude marketplace describes `bull-bear` as a "Bull/bear/base case scenario framework for a given company." The skill's name mentions only two of them, but the base case is part of the framework too.

In investing terms, the bull case is the optimistic scenario, the bear case is the pessimistic one, and the base case is the central expectation. The framework applies to a given company. `bull-bear` is one of six skills in the Daloopa plugin, which its listing describes as financial analysis skills powered by Daloopa's institutional-grade data.